# Asset Balances, Asset Balances V2 and Historical Balance Format compared

The report catalog of the tres-report-advisor skill, in the TRES Finance plugin for Claude Code, lists three closely related balance reports. Time Capsule is the export option that reconstructs balances at a past date.

| | Asset Balances | Asset Balances V2 | Historical Balance Format |
|---|---|---|---|
| API type | `RAW_BALANCES` | `RAW_BALANCES_V2` | `HISTORICAL_BALANCE` |
| Data | Current balances | Same underlying data as Asset Balances | Asset Balances columns, reconstructed at the selected past date |
| Time Capsule | Supported | Not supported | Generated by it |

Asset Balances has six tabs: By Asset, By Wallet, By Platform, By Position, Cost Basis and raw_data. The catalog names it the source of truth for current balances, and it matches the Assets UI. Among its key columns are Amount (T), Fiat Value ($), Unit Price ($), Cost Basis ($), Unrealized Gain ($), Balance State, Reconciliation Status and Is Verified. Its listed uses are portfolio overview, wallet audits, cost basis review, unverified token cleanup, staking position checks made by filtering Balance State, and historical lookup when Time Capsule is on.

V2 has three tabs (Asset Balances - PT, Cost Basis, raw_data) and a cleaner layout, which suits board and executive reporting, cost basis summaries by asset class and sharing with external parties. Because it lacks Time Capsule, a historical lookup requires Asset Balances with Time Capsule or the commit-based Archives report.

Historical Balance Format is not a standalone UI report. It is produced only by exporting Asset Balances with Time Capsule enabled.